A senior counsel at an events company likes the idea of stock replies to supplier questions but has two worries: that a form answer will go out when a matter deserves individual handling, and that a generic risk scale will not match how his company rates problems. Anthropic's Legal Productivity Plugin can be customized on both points. Its response templates, which a team defines for common inquiries, support variable substitution, so variable parts of a template are filled in for the case at hand. They also include built-in escalation triggers for situations that should not use a templated response, which addresses his first worry. For the second, the plugin's risk assessment matrix can be customized to match the organization's risk appetite and its classification scheme. The plugin still does not provide legal advice, and conclusions should be verified with qualified legal professionals.